# Self-check: four questions on offering Enterprise Frontier Safeguards

These questions are for staff at a platform that offers Enterprise Frontier Safeguards (EFS) to its customers through Claude Platform. A customer is represented by a user profile, and a mark records that the platform found the customer eligible.

**1. A customer was marked when the platform had only the zero data retention (ZDR) terms. What has to happen before anyone touches that mark?**

The platform completes its organization setup, including the EFS terms, and asks its Anthropic account team to confirm that this customer can be marked for EFS. It holds until the team answers, since the steps that follow end the customer's ZDR.

**2. The confirmation arrives. In what order does the rest go?**

The customer's ZDR requests are paused or moved to 30-day retention. The platform removes the mark, marks the customer again and checks the status. Requests go to a workspace with EFS on only once Anthropic has approved the user profile.

**3. A test request succeeds in the EFS workspace with no `storage_not_approved` error. Does that prove the user profile is approved?**

No. Approval errors are not a way to find unapproved user profiles, because some of their requests might not be refused. Such a request is still subject to EFS, and the workspace's bucket holds its safety data.

**4. Responding to a Safety Case returns a 403 error, and the customer reviews that Safety Case from their own bucket. What does the platform do?**

It leaves the response to the customer.